A user whose Console sign-in is refused by the API is told to run `/login` as of Claude Code 2.1.326; before that version, the error pointed to an admin setting. Teams that use up their pooled group budget also get more detail, because the message states when the budget resets. For connection trouble after a CA renewal, the same version supplies a possible cause and what IT can change in the text of the error named `CERT_SIGNATURE_FAILURE`.